A strict tool call on the Claude Messages API might deliver its input all at once, at the end of the call, even though the response is streaming. Code reading the stream shouldn't count on the `input` of such a `tool_use` block building up gradually. The block can also stay open with no `content_block_stop` event, so tool calls should be run only when the stop reason is `tool_use`.